Claude 101 is a Claude Academy course on using Claude for everyday work. It begins with a first conversation and effective prompting, and its coverage extends to projects, artifacts, skills, and connected tools. In the Claude for higher education collection, Claude 101 is listed under "Start here" together with AI Fluency for educators and AI Fluency for students.